**Q: I have Google Drive hooked up to Claude, and I also have a design Skill. Is it one or the other, or can a single request use both?**

Both can work in the same request. Claude Skills operate alongside tools you have enabled through MCP connectors, the connections that give Claude access to tools such as Google Drive. The connector supplies access to your files, and the Skill supplies packaged expertise, here a design process. With Google Drive connected via MCP, you can ask Claude to pull an existing presentation from your Drive and improve it using the design skill. You can also ask Claude to show you how the Skill and the MCP connection work together on that task.